Oskar, a platform engineer, builds the machine image that every developer at his company boots from. He'd like the company's key already configured so colleagues can run Claude Code on day one, but he has read that intermediating credentials is forbidden and hesitates.

His plan is allowed. Anthropic's credential restrictions don't limit how customers provision and manage their own API keys or third-party inference provider credentials. Configuring an API key in a development environment, a secrets manager, or a machine image for the customer's own authorized users is a permitted example.

Two conditions attach. The resulting usage must be billed to the key owner under its agreement with Anthropic or the applicable provider, and it must not be resold or intermediated. Oskar's company owns the key, pays the bill, and limits it to its own authorized staff. Reselling that usage to outside customers would fall outside the permission.